After rewriting half of her Agent Skill for drafting job postings, a recruiter feels the new version reads better but knows she is biased toward her own edits. Anthropic added comparator agents to skill-creator in its March 3, 2026 update for this kind of question. Comparator agents run A/B comparisons in two forms: one skill version against another, or a skill against no skill at all. They judge the outputs without knowing which is which, so the author can tell whether a change actually helped. The recruiter can compare her old and new versions this way, and she can also compare the skill with no skill to see whether having it makes a difference.